**The event list loads, the conversation panel doesn't**

An esports league's admin dashboard shows a running list of what happens in its Claude organization. A developer adds a panel that opens chat content, reuses the same key, and receives a 403:

```json
{
  "error": {
    "type": "permission_error",
    "message": "Missing required scopes. Got: ['read:compliance_activities'] Needed one of: ['read:compliance_user_data', 'read:org_audit']"
  }
}
```

Two levels of Compliance API access explain this. The Activity Feed, the organization-wide activity events at `GET /v1/compliance/activities`, accepts any key that carries `read:compliance_activities`. claude.ai chats, files, projects, and session transcripts call for a Compliance Access Key with `read:compliance_user_data`.

The list can keep its current key. For the new panel, a primary owner or organization owner creates a Compliance Access Key in claude.ai with that scope. A Console Admin API key won't serve, because its scopes aren't selectable and it doesn't reach that content.